Two situations with customer-owned storage on Google Cloud Storage can tempt you to start over: you want a different encryption key, or the original default key can't be restored. Starting over in Enterprise Frontier Safeguards (beta) means a new bucket registered under a new name, plus a new setup file applied from a new empty folder. Neither step should happen until you have been in touch with your Anthropic account team.